The SDK is already on its latest version, yet the client for the Claude Managed Agents beta on Amazon Bedrock still cannot obtain the IAM role's credentials. The next move is to place the credentials from your AWS profile directly in the shell, where they take priority over `AWS_PROFILE`. They last only until expiry, at which point a fresh run and a program restart are both needed. With AWS CLI version 2, and `my-profile` replaced by the real profile name, the command is:

```bash
eval "$(aws configure export-credentials --profile my-profile --format env)"
```